**The Operations plugin for Claude**

The Operations plugin is built to help optimize business operations. It covers five areas: vendor management, process documentation, change management, capacity planning and compliance tracking. The plugin ships with a set of operations skills meant as a starting point, among them `/risk-assessment`, which identifies, assesses and mitigates operational risks. In Claude Cowork it is a suggested starting point for a vendor risk review.